`PairedDelta.mean` is the average of per-case differences between a variant and a reference in hillclimb state schema v2 (claude-api skill eval reports). For one case, the difference is the variant's mean across its repetitions (reps) minus the reference's mean across its reps. Cases missing from either side are not counted, and `n` gives the number of cases present in both variants.

```ts
mean: number,   // mean of per-case (variant_mean - ref_mean)
n:    number,   // cases present in BOTH variants
```